A food truck's ordering kiosk draws each part of an order on screen as it streams in: dish, then size, then sauce. During a demo the screen stayed blank for a while and the entire order appeared in one go, which the developer filed as a bug.

The behavior is expected with strict tool use on the Claude API, where `strict: true` makes tool inputs follow a JSON Schema. A streamed strict call from a model such as `claude-opus-5-6` has two delivery patterns: one parameter at a time, or all at once when the call ends. Client code has to plan for both. The `tool_use` block starts only when its first input is ready, so a quiet stretch can precede it. The kiosk should render whatever it has and submit the order only after `message_stop` arrives with the stop reason `tool_use`.